**Q: If the folder I launched Claude Code from gets renamed or deleted, does that stop the background service from starting?**

Not since Claude Code v2.1.246. That release started the background service from your home directory. As a result, on macOS and Linux, a starting directory that had been deleted or moved no longer blocked the service from starting, as it could in earlier versions.

The background service is what Claude Code starts for background sessions, the full conversations that keep running without a terminal attached and that you manage in agent view. Agent view opens with `claude agents` and is in research preview.